**Whether to spell out the tool in every prompt**

Since connecting a docs search service to Claude Code, Sanjay has started each prompt with a reminder telling Claude which tool to use. He keeps the phrase in a text snippet and pastes it in all day.

He can usually drop it. The service is an MCP server, which gives Claude Code extra tools through the Model Context Protocol, and in a session Claude chooses relevant tools on its own. Naming a server is useful when the request must go through that particular one, for instance while testing a new connection. With the Claude Code documentation server registered as `claude-code-docs`, Sanjay would write:

```text
Use the claude-code-docs server to look up what MCP_TIMEOUT does
```

The name guarantees that the lookup goes through this server rather than another tool, such as web fetch, that could answer the same question.